**Telling a missing tool from bad arguments in the MCP Inspector**

A rejected `tools/call` may show up in the MCP Inspector as **Unknown Tool** or as **Invalid Parameters**, whichever protocol era (legacy or modern) the connection uses. The numeric code cannot separate them, so the message text decides. If it names a tool that the server doesn't list, you see the first panel, and otherwise the second. Different codes receive neither panel, only a generic failure. The single code behind both panels is `-32602`.